Lead-triage, a skill in Anthropic's Small Business plugin, has a happy-path example that uses lead age as a timing signal. The top-ranked sample lead, Sarah Chen, is 12 days old, and the example marks her as in the "prime window." The third-ranked sample lead, Priya Nair, is 18 days old and is labeled "approaching stale," with one more value-add touch suggested before she is deprioritized.